**Automatic caching on the Messages API**

Automatic caching is the form of prompt caching that keeps the newest messages of a growing conversation cached. It is turned on by passing `cache_control` to `messages.create()` at the top level, beside `model` and `messages`, rather than on a single message. The API then places the cache marker at the end of each request, so the marker advances turn by turn. Settings don't carry over between requests, so every request needs the field. Amazon Bedrock (`bedrock-runtime`) rejects it with a 400 error on models without automatic caching there. In the Python SDK:

```python
response = client.messages.create(
    model="claude-opus-5-5",
    max_tokens=4096,
    cache_control={"type": "ephemeral"},
    messages=messages,
)
```